# How to containerize the Zoom plugin's Linux transcription bot

These steps reproduce the Docker deployment from the Linux transcription bot guide in the Zoom plugin (partner-built/zoom-plugin, GitHub repository anthropics/knowledge-work-plugins). The bot is headless, and the container supplies its audio setup through PulseAudio.

1. Start from `ubuntu:22.04` and install the dependencies: the build tools `build-essential` and `cmake`, eight X11/XCB libraries, the GLib and libcurl development packages, and PulseAudio with its utilities.
2. Create `~/.config/zoomus.conf` with a `[General]` section that sets `system.audio.type=default`. This is the Dockerfile's step for headless audio.
3. Copy `zoom_meeting_sdk/` to `/app/lib/`, and copy the `transcription_bot` binary and `setup-pulseaudio.sh` to `/app/`. Mark the script executable.
4. Set the CMD so that the script runs before the bot.

```dockerfile
FROM ubuntu:22.04

RUN apt-get update && apt-get install -y \
    build-essential cmake \
    libx11-xcb1 libxcb-xfixes0 libxcb-shape0 libxcb-shm0 \
    libxcb-randr0 libxcb-image0 libxcb-keysyms1 libxcb-xtest0 \
    libglib2.0-dev libcurl4-openssl-dev \
    pulseaudio pulseaudio-utils

RUN mkdir -p ~/.config && \
    echo "[General]\nsystem.audio.type=default" > ~/.config/zoomus.conf

COPY zoom_meeting_sdk/ /app/lib/
COPY transcription_bot /app/

COPY setup-pulseaudio.sh /app/
RUN chmod +x /app/setup-pulseaudio.sh

CMD ["/app/setup-pulseaudio.sh && /app/transcription_bot"]
```

5. Write `setup-pulseaudio.sh`. It starts the PulseAudio daemon and then loads `module-null-sink` twice, once to make a virtual speaker and once to make a virtual microphone.

```bash
#!/bin/bash
pulseaudio --start --exit-idle-time=-1

pactl load-module module-null-sink sink_name=virtual_speaker

pactl load-module module-null-sink sink_name=virtual_mic

echo "PulseAudio configured for headless operation"
```

The two `pactl` commands differ only in `sink_name`: `virtual_speaker` for the first device and `virtual_mic` for the second.